An online woodworking course already sends its lessons to Claude as custom content documents with citations switched on. Its display code checks only for character ranges and page numbers, so the "where this came from" panel under each answer stays blank.

A citation is a pointer from Claude's answer to supplied material, and in the Claude API C# SDK its type depends on the kind of document. Custom content documents produce `CitationContentBlockLocation`, which locates the passage by block rather than by character or page. It exposes `CitedText`, `StartBlockIndex` and `EndBlockIndex`:

```csharp
foreach (var citation in text.Citations ?? [])
{
    switch (citation.Value)
    {
        case CitationContentBlockLocation b:
            Console.WriteLine($"{b.CitedText} (blocks {b.StartBlockIndex}-{b.EndBlockIndex})");
            break;
    }
}
```

In this loop `text` is a response `TextBlock`, whose `Citations` is null when it cites nothing. `TryPickCitationContentBlockLocation` picks out the same type without a switch.